**Why is the prompt shown as `<REDACTED>` in my trace?**

*Q: I turned on tracing in Claude Code so I could see which prompts make slow turns, but all I get is `<REDACTED>`. Can I see the text? And do I lose the timing if I leave it hidden?*

Redaction is the default. On the `claude_code.interaction` span, which opens when a user prompt starts a turn, `user_prompt` holds `<REDACTED>` until you set this variable:

```bash
export OTEL_LOG_USER_PROMPTS=1
```

Leaving it unset costs you only the text. Two related attributes aren't gated by any variable: `user_prompt_length`, the prompt's length in characters, and `interaction.duration_ms`, the wall-clock duration of the turn. You can find slow turns and compare them with prompt size without exporting prompt text. Tracing in Claude Code is a beta feature.